**Choosing the model for future direct messages with Claude**

To decide which model new one-to-one Slack conversations with Claude will use, open the Claude app's **Home** tab and pick from the model selector there. It appears only when the organization has model selection enabled. An existing conversation keeps its model regardless of the pick, and the way to alter it is a switch request sent in that conversation. Both routes belong to Claude Tag, available on Team and Enterprise plans.